Three Python SDK calls, `client.files.upload`, `client.beta.sessions.create` and `client.beta.sessions.events.send`, run a Claude Managed Agents (beta) outcome against an uploaded rubric. An outcome is a target result, and the rubric is its markdown scoring document. The `agent` and `environment` objects must exist beforehand, since they are created separately from the session.

```python
from pathlib import Path

from anthropic import Anthropic

client = Anthropic()

rubric = client.files.upload(file=Path("/tmp/rubric.md"))

session = client.beta.sessions.create(
    agent=agent.id,
    environment_id=environment.id,
    title="Financial analysis on Costco",
)

client.beta.sessions.events.send(
    session_id=session.id,
    events=[
        {
            "type": "user.define_outcome",
            "description": "Build a DCF model for Costco in .xlsx",
            "rubric": {"type": "file", "file_id": rubric.id},
            "max_iterations": 5,
        }
    ],
)
```